**The `models` block in the Claude apps gateway**

`models` is an optional block in `gateway.yaml`, the file that configures a Claude apps gateway deployment. It holds a model list curated by the administrator. The gateway serves that list at `/v1/models` and uses it to translate model IDs for each upstream, meaning each provider that inference requests go to. Although optional in general, the block becomes required in three cases: Amazon Bedrock regions that are non-US or AWS GovCloud (US), Amazon Bedrock provisioned-throughput ARNs, and Microsoft Foundry deployment names.